**So here's my puzzle. Claude asked to call my inventory lookup, refused before anything came back, and then a different model took over. That call is still sitting in the `assistant` message. I've always answered every tool call, so do I execute this one and send a result?**

Don't run it. With Resumable Messages (beta on the Claude API, header `resumption-2026-10-08`), a `fallback` block marks another model taking over a refused turn. The API skips each tool call that has no result and comes before a `fallback` block in the same `assistant` message.

Your inventory lookup matches both conditions, so it's a skipped call and must not be executed. If the block is complete, leave it in `messages` unchanged, since complete blocks go back as received.